Returning from two weeks of leave, a study start-up lead finds a colleague's project folder and wants to know whether the protocol workflow ran to the end. The clinical-trial-protocol skill in the healthcare plugin of Anthropic's anthropics/healthcare repository records this in `waypoints/intervention_metadata.json`. Its final step keeps the existing fields and writes:

```json
"completed_steps": [
  "00-initialize-intervention",
  "01-research-protocols",
  "02-protocol-foundation",
  "03-protocol-intervention",
  "04-protocol-operations",
  "05-concatenate-protocol"
],
"protocol_status": "complete",
"final_protocol_file": "waypoints/protocol_complete.md"
```

Six entries in `completed_steps`, ending with `05-concatenate-protocol`, show that the parts were joined. The `final_protocol_file` value gives the path of the finished markdown document. If the list is shorter, the skill allows an interrupted workflow to continue from any step.